**Does analyzed file content reach the inference provider?**

The inference provider configured for Claude Desktop on third-party (3P) receives the Chat conversation, which includes whatever Claude has read. Processing a file with code in the local sandbox doesn't exempt it: its content travels off the device along the routes that carry everything else in that conversation. This holds for files handled through advanced file analysis, the Chat feature for running code against attachments.